`@anthropic-ai/bedrock-sdk` 1.2.0, dated 2026-12-01, added support for Claude Managed Agents on Amazon Bedrock. The package is Anthropic's TypeScript SDK for Bedrock, and this addition was the only feature recorded for the 1.2.0 release. It followed version 1.1.0 of 2026-10-22 and preceded version 1.3.0 of 2026-12-09.